**What a binder design panel is compared with in binder-gauntlet**

Screen results for newly designed protein binders need a reference point, and in the anthropics/life-sciences repository that reference is a set of positive and negative control sequences. The controls get no separate procedure: they pass through exactly the screen applied to the designs. This step is Part A3 of the gauntlet in the binder-gauntlet skill, and the sequences come from `controls/`. The comparison of the design panel with the controls belongs to `rubric.md` Part 3.